**`block.input` is a proper object, just missing a key. Is that a different kind of failure from broken JSON?**

*Hand-written TypeScript loop on the Claude API, tools marked `eager_input_streaming: true`.*

Treat the two identically. That flag streams tool input without server-side validation, and in a manual loop no helper checks it, so your code does. In TypeScript:

```ts
const result = schema.safeParse(block.input);
if (!result.success) {
  // same path as invalid JSON: do not run the tool
}
```

The Python equivalent is a pydantic model or explicit type checks. Input that parses but fails the schema is often malformed JSON that the SDK's tolerant parser truncated without complaint. Skip the tool, and because you still hold the `tool_use` block, send back a `tool_result` with `is_error: true` containing the raw input so Claude can retry.